**Say Claude spots an ITAR marking while prepping a quote request. What should I expect it to tell me?**

Under the `supplier-quote-request` skill in Claude for Manufacturing, the report on restricted data has three parts. Claude is instructed to report the finding as blocking, to name what was found and where it was found, and to state the specific question that needs answering. For an ITAR marking, "what and where" would be the marking and its place, such as the drawing's title block or border. The question is usually twofold: whether the candidate supplier holds the required registration, and whether an export authorization covers the disclosure. The skill has Claude pose that question and route it to the plant's compliance owner, not answer it.